# Handover letter: the travel-booking agent now runs on Claude Opus 5.6

Dear Tomas,

You're inheriting our Messages API agent, which moved from Claude Opus 4.6 to Claude Opus 5.6. Four parts of the loop look odd until you know why they exist.

First, the guard before we display a reply. The agent has a tool that messages the traveler. When Claude Opus 5.6 answers through a tool like that, its response to the tool result might have no `text` block. We check that the block exists before reading it.

Second, the fixed first line in supervisor notes. When a human approves a fare, we insert a system message right after the tool results. In that position, Claude Opus 5.6 might ignore text such as a decision or a handoff note, so each message opens with a line that introduces it:

```text
The following is a decision from the booking supervisor.
Approved: book the 09:40 flight.
```

Third, the deleted counter. We used to force a status message after every three tool calls. Claude Opus 5.6 writes its own updates during long agentic tasks, so we dropped the schedule and prompt for progress updates.

Fourth, the `exclude_tools` list. Context editing (beta) clears tool results from the context. Claude 5.5 and earlier models get a warning beforehand, and Claude Opus 5.6 doesn't. The agent saves itineraries in time with the memory tool, but in testing it didn't save fare quotes. The fare lookup tool is therefore named in `exclude_tools`. Repeat that check for every tool you add.

Regards,
Ines